**What a session's user means for sign-ins and identities**

Every session on a Claude Code self-hosted runner runs as the runner's own user. Behind the self-hosted Agent Proxy, in public beta, two precautions follow. The cloud identity and Kubernetes service account of the runners get none of the rights excluded to protect the proxy's VM and disk. Sign-ins that shouldn't be sent through the proxy, a `.netrc` entry for example, are left out of the runner image. When sessions do need to sign in to a host, store that sign-in as a credential in a Claude Tag bundle.